**Q: I maintain an integration on Zoom Contact Center's Legacy Reports. I recall that agent leg reports and time sheet reports fall under the same scope. Is that so?**

It is, and two more endpoints share it. According to the granular OAuth scopes reference in the partner-built Zoom plugin for Claude, found in Anthropic's knowledge-work-plugins repository, four Legacy Reports endpoints use `contact_center:read:agent_report:admin`:

- List historical queue's agents reports
- List agent leg reports
- List agent's time sheet reports
- List historical agent reports by queue

One agent-related report sits outside that group. List agent's status history reports is given a different scope, `contact_center:read:agent_status_report:admin`, in the same reference.